**The MCP Task exception among limits**

An MCP Task is the one case in which async tools, in beta for Claude Managed Agents, change a limit's value: a call that becomes an MCP Task gets a different time limit. All other limits have the same values that they have without async tools. Two of them are counted per script, over its whole life: the limit on the script's output and the limit on the results of its calls.